An organization billed directly by Anthropic can get an email once spending in a Claude Platform workspace hits an amount that the organization picks. Direct billing by Anthropic is the condition for this kind of alert. The setup lives on the Claude Console's Spend limits page, where the **Add notification** or **Edit** button appears beside the label **Email notifications**.